**I'd like tickets classified by Claude because the helpdesk told my code about them, with no timer involved. Is that a recognized pattern?**

Yes, it is called push-based integration, and it runs on webhooks. The support ticket system fires a webhook event at your routing service. That service then classifies the ticket's intent with Claude and routes the ticket. Compared with pulling tickets on a schedule, this design is more web-scalable. Its price is that you must expose a public endpoint for the ticket system to send its events to. You also need to wrap the classification script in a service, and whether the pattern is open to you depends on the APIs that your ticketing system provides.